Even plain names like `scores.csv` come out blank in a sports league's download client, which searches response headers for `filename="..."`. Its progress check also compares a hex digest with a header and never matches.

File downloads from the Compliance API (Claude Enterprise) use RFC 5987 extended form for every file name, ASCII included: `Content-Disposition: attachment; filename*=utf-8''<percent-encoded filename>`. `Content-MD5` is the MD5 digest of the served bytes, base64-encoded per RFC 1864. `Transfer-Encoding: chunked` is always set. In Python, given the response headers and the downloaded bytes:

```python
import base64, hashlib
from urllib.parse import unquote

name = unquote(headers["Content-Disposition"].split("filename*=utf-8''")[1])
intact = base64.b64encode(hashlib.md5(body).digest()).decode() == headers["Content-MD5"]
```

The decoded name is untrusted and needs sanitizing before it becomes a path.